`kms:CreateKey` and `kms:PutKeyPolicy` let you create AWS KMS keys and set their key policies. Setting up customer-managed encryption keys (CMEK) on Claude Platform on AWS requires both, in the AWS account that hosts your organization. Two more prerequisites sit alongside them: CMEK has to be turned on for the organization, and you need the **Admin** role in the Claude Console.